After a long break from a hobby project that writes tide reports for surfers, a developer clicks an old browser bookmark for `console.anthropic.com` and lands on an unfamiliar address. She hesitates before signing in, unsure whether the page is genuine.

The new address is expected. On January 12, 2026, the Claude Console moved to `platform.claude.com` as part of the Claude brand consolidation, and `console.anthropic.com` began redirecting there. The redirect was automatic, so existing bookmarks and links kept working without edits.

She can keep the old bookmark or save `platform.claude.com` directly. The documentation sits beside the Claude Console at `platform.claude.com/docs`, a site that launched on November 19, 2025.